Agent view, the session manager that Anthropic added to Claude Code on May 11, 2026, lets a user kick off new agents, send them to the background, and jump in only when Claude needs them. It shows at a glance three states: which agents are waiting on the user, which are still working, and which are done.